**We're moving from uploading plugins by script to a Git-synchronized marketplace in Claude Enterprise. Will our Activity Feed monitoring keep working unchanged?**

Not entirely, because the Compliance API Activity Feed reports Git synchronization differently from uploads. Three things change:

- **New plugins:** a plugin that a synchronization creates emits only `claude_plugin_version_created`. There is no `claude_plugin_created` for it.
- **Attribution:** versions that a synchronization stores belong to a `system_actor`. Your script's Plugins API writes were attributed to an `api_actor` with its key's `apikey_` ID.
- **Removals:** a plugin that a synchronization removes emits no per-plugin event.

Update any rule that depends on `claude_plugin_created` or on your key's ID. To catch removals, re-list the full inventory periodically with `GET /v1/organizations/plugins`.